Rather than typing the model ID `claude-opus-5-6` as a string, the Claude API quickstarts for Java, PHP, Ruby and Rust choose that model with a constant from their Anthropic SDK. Ruby gives the full path, `Anthropic::Model::CLAUDE_OPUS_5_6`. PHP writes `Model::CLAUDE_OPUS_5_6`, and Java uses a dot, as in `Model.CLAUDE_OPUS_5_6`. Upper case stops there, because the Rust constant is in PascalCase: `Model::ClaudeOpus5_6`.

```java
MessageCreateParams.builder().model(Model.CLAUDE_OPUS_5_6)
```

```rust
MessageCreateParams::builder().model(Model::ClaudeOpus5_6)
```